The flashcard-review skill, part of the Studytote plugin for Claude, runs a spaced-repetition flashcard review. The review covers the student's saved cards that are due. Studytote's listing in the Claude plugin marketplace gives three sample requests for which the skill is meant: "quiz me", "review my flashcards" and "test me on my cards". It is one of the plugin's five study-coaching skills.